**`external_storage.failed`: two delays to add together**

`external_storage.failed`, sent by Claude API organization webhooks (beta) when a customer-owned storage bucket fails Anthropic's check, has a short delay and a long one. The short delay runs from the failing check to delivery and is usually about 15 minutes. The long delay comes from the schedule: the check runs once a day, so the event can arrive a day or more after the change in your bucket. Later checks don't resend the event while the same bucket keeps failing.